**Our team added my Claude Code marketplace from a folder on a shared drive, and the plugin loads in place. I assumed I had to bump the version before anyone saw my edits, but a colleague got them anyway. Is something broken?**

Nothing is broken. When users add a marketplace from a local path and load a plugin in place, Claude Code doesn't use `version` to decide what they run. At the start of every session it loads whatever files you currently have there, no matter what the version string says. So your colleague picked up the edits simply by starting a new session, and leaving the version untouched won't keep in-progress changes away from those users.